The tier cap and a self-set limit have different effects on Claude Models on Google Cloud (Anthropic managed). Each of the Start, Build, and Scale usage tiers carries a monthly spend cap, and reaching it pauses API usage until the following month. A spend limit is a lower value that the organization chooses in the Claude Console. When spend reaches that limit, requests return the spend limit error. Either threshold can take effect late, since recent usage can take a few hours to count.